**`email_address` on a `user_actor`**

`email_address` accompanies `user_id` in a `user_actor`, the sender type that the Safety Cases API (beta) reports on Claude Platform for a flagged message sent with a personal key or a user's sign-in. It's always `null` if the organization has no parent organization, and other organizations can see `null` too. The remaining Claude Platform sender types use IDs: `api_actor` has `api_key_id` for a workspace key, and `service_account_actor` has `service_account_id` for a service account.